**Our GitHub Enterprise host runs on port 8443, and its repos are missing from the Bundle read**

*Does that mean the Claude Tag Bundle has no access to them?*

Not necessarily. Get Bundle Repositories in the Claude Tag API (beta, Claude Enterprise organizations only) leaves out access through a GitHub Enterprise host that uses a port other than 443 or that is set up twice. It also leaves out access to a personal account's repositories. Both kinds can be write access. Clearing the write access and read-only lists through Update Bundle Repositories doesn't remove them, because this access stays in the Bundle. To change it, use claude.ai.